After creating an agent, an environment and a session, a museum's web developer wants to give the agent its first instruction and follow what it does. He has two calls in front of him, one for sending and one for listening, and isn't sure which comes first.

The Claude Cookbook pattern for Claude Managed Agents opens the event stream first, sends the kickoff message inside the `with` block, and then iterates over `stream`. The kickoff is a `user.message` event whose `content` holds a text block. Both calls sit under `client.beta.sessions.events` in the Python SDK:

```python
kickoff = {
    "type": "user.message",
    "content": [{"type": "text", "text": "Draft labels for the new exhibit."}],
}

with client.beta.sessions.events.stream(session_id=session.id) as stream:
    client.beta.sessions.events.send(session_id=session.id, events=[kickoff])
    for ev in stream:
        print(ev.type)
```

In a real run, the loop body answers custom-tool calls and breaks on a terminal idle or on termination.